Could a half-configured tunnel leak a readable request onto a third party's network? With private Model Context Protocol (MCP) servers reached through Claude Platform, it cannot, because Anthropic waits for a CA (certificate authority) certificate to be registered before it makes any connection to the tunnel. Every payload crossing Cloudflare, the transport provider, is therefore encrypted, although Cloudflare does get metadata about the connection. This rule belongs to MCP tunnels on Claude Platform, currently in research preview.